The project tag endpoints of the Admin API (beta, for eligible Claude Enterprise organizations) read and set cost-reporting labels on both kinds of claude.ai project. A classic project bundles chats, and its ID starts with `claude_proj_`. A project in the new projects experience is one ongoing conversation in which Claude coordinates related work, and its ID starts with `chan_`. This Python SDK call reads a classic project's tags, and a `chan_` ID goes in the same position:

```python
client = anthropic.Anthropic()

project_tags = client.beta.organization.apps.projects.tags.retrieve(
    "claude_proj_01KGp4eZNug9ri4kE35RSppq"
)
```